**Is there a worked example of several Claude agents cooperating, instead of one agent doing everything?**

Yes. The Claude Cookbook notebook "The chief of staff agent", published September 12, 2025, builds a multi-agent system in Python with the Claude Agent SDK. It introduces subagents, hooks, output styles and plan mode, adding features incrementally and explaining for each one what it is, why you would want it and how to implement it minimally.

The scenario is an AI Chief of Staff for a 50-person startup that just raised a $10M Series A. The finished agent coordinates specialized subagents that each handle a different domain, aggregates insights from multiple sources, and gives the CEO executive summaries with actionable recommendations.